Checking on a Claude batch later, or reading its results, requires the batch's ID, and that ID comes from the object handed back at submission. In the Anthropic Java SDK for the Message Batches API, passing a built `BatchCreateParams` (called `batchParams` here) to `create(...)` yields that object:

```java
MessageBatch batch = client.messages().batches().create(batchParams);
batch = client.messages().batches().retrieve(batch.id());
```

The value of `batch.id()` also goes to `resultsStreaming(...)`, and the status is available from `batch.processingStatus()`. The object's full class name is `com.anthropic.models.messages.batches.MessageBatch`.